Novelists upload whole manuscripts to a continuity checker and then ask question after question about them. Its founder, comparing Claude Fable and Mythos versions, cares most about the price of rereading the same manuscript.

With prompt caching, a reread of a cached prefix is billed as a cache hit. Prices per million tokens (MTok):

| Models | Base input | 5-minute write | 1-hour write | Cache hit | Output |
| --- | --- | --- | --- | --- | --- |
| Claude Fable 5.2, Mythos 5.2 | $8 | $10 | $16 | $0.20 | $40 |
| Claude Fable 5.1, Mythos 5.1 | $10 | $12.50 | $20 | $0.25 | $50 |
| Claude Fable 5, Mythos 5 | $10 | $12.50 | $20 | $1 | $50 |

The 5.1 and 5 rows differ only in the hit price, where Fable 5 and Mythos 5 cost four times as much. Claude Mythos 5.2, Mythos 5.1 and Mythos 5 have limited availability.